Being able to read a vault's credentials does not allow a caller to run the MCP OAuth check on one of them. On Claude Models on Google Cloud (Anthropic managed), `POST /v1/vaults/{vault_id}/credentials/{credential_id}/mcp_oauth_validate` checks a stored MCP OAuth credential, and Google Cloud IAM authorizes it through `vaults.verify` instead of `vaults.get` or `vaults.update`. Two of the three predefined roles grant `vaults.verify`, namely `roles/claude.user` and `roles/claude.admin`, while `roles/claude.viewer` is left out.